**Q: I switched on retention for our staging Workspace and Claude Fable 5.1 works there. Production still fails. Did the setting not carry over?**

It doesn't carry over. In a Claude API organization that uses zero data retention (ZDR), data retention is configured at the Workspace level in the Claude Console. Enabling it for staging changed staging only, and your production Workspace is still under ZDR.

Covered Models such as Claude Fable 5.1 require 30-day retention unless Anthropic has expressly authorized them under ZDR for your organization. So you need to turn retention on separately for every Workspace that will call them. Open the **Data retention** page (platform.claude.com/settings/privacy), pick production from the dropdown menu, and repeat the steps. If production runs in the default Workspace, its retention is managed at the organization level, so you'd create a new Workspace.